**Latest or fixed Skill version: which one goes where?**

For Agent Skills on the Claude API, the choice follows the environment.

- **Production:** pin each Skill to a specific version. A request without `version` uses the latest one, so an unpinned production agent changes as soon as someone in the workspace uploads a new version.
- **Development and testing:** use the latest versions. These environments exist to validate changes before they are promoted to production, so they should see new uploads.

In practice, a new version gets exercised in development and testing first. The production pin moves to it only after the full evaluation suite has passed and the update has had a full security review.